**`/auth/callback` and `/auth/gateway-callback` on `pivot.claude.ai`**

`pivot.claude.ai/auth/callback` is the redirect target for Google sign-in to Vertex AI in Claude's Office add-ins, and `pivot.claude.ai/auth/gateway-callback` is the dedicated target for MCP connector authorization. Both flows use the OAuth 2.0 authorization-code grant. In each case the redirect URL contains two query parameters:

- `code`: a one-time authorization code, not an access token
- `state`: a random value the add-in generated before sign-in started